Switching an API key off in a way that can be reversed later is done in the Claude API's beta organization API with `POST /v1/organizations/api_keys/{api_key_id}/disable`. The key then stays off until someone enables it again, which is done with `POST /v1/organizations/api_keys/{api_key_id}/enable`. The first call is the Disable API Key endpoint, and the call that restores a disabled key is Enable API Key.